# Walkthrough: a stock-count spreadsheet for a chain of garden centers

A retailer with 60 stores wants a Claude agent to collect stock levels and return an Excel workbook.

**The data connection.** Stock figures sit behind the retailer's own service, so the developer defines a custom tool with a name, a description and an input schema that takes a store number. Claude only requests calls. The retailer's code executes each one and hands back the result.

**Many calls.** A manager who asks about three stores is served well by parallel tool use, where Claude calls several tools in one response. The full count of 60 stores points to programmatic tool calling: Claude calls the tool from code in the code execution container, which avoids one model round trip per call.

**The workbook.** An Agent Skill is a reusable package of instructions, metadata and optional scripts, which Claude applies automatically when it is relevant to the task. Anthropic's pre-built Agent Skills cover PowerPoint, Excel, Word and PDF files, so Excel output needs no skill authoring. The retailer's reorder rules are a different matter. The developer writes those as a Custom Skill and uploads it to the workspace.

**Files in and out.** The product master list goes up once through the Files API, and later requests point to it by `file_id`. The same API retrieves the finished workbook, because it can download files that skills or the code execution tool create.